**Q: I'm following the Zoom plugin's Windows Custom UI example, and I figure that if `HasLicense()` comes back with an error, the app should bail out. Is that how the example handles it?**

It doesn't bail out. The Custom UI example for the Zoom Meeting SDK on Windows, included in the Zoom plugin in Anthropic's knowledge-work-plugins repository, treats the license check on the Custom UI manager (`pCustomUIMgr`) as optional. When the result is anything other than `SDKERR_SUCCESS`, it prints a warning and carries on:

```cpp
// Optional: check license (log warning, don't abort)
err = pCustomUIMgr->HasLicense();
if (err != SDKERR_SUCCESS) {
    std::cout << "WARNING: HasLicense returned " << err << std::endl;
}
```

After the check, the example goes on to register the manager's event listener and create the video container, whatever `HasLicense()` returned.